**Reading a subsidiary's marketplace from headquarters**

Marcus works in central IT for a hotel group whose regional brands are separate Claude Enterprise organizations linked under one parent. He has been emailing each brand's administrator for details of their plugin marketplaces and would rather fetch them himself.

Get Plugin Marketplace, in the Claude API's Plugins API, has an optional query parameter for this, `organization_id`. It names a child organization of the parent to read in place of the organization the key was created in. The key must have the `read:org_audit` or `read:compliance_org_data` scope and must have been created for all of the parent's linked organizations. The second scope works only while the Compliance API is enabled.

The value is the child's UUID or its `org_`-prefixed ID:

```bash
curl "https://api.anthropic.com/v1/organizations/plugin_marketplaces/$MARKETPLACE_ID?organization_id=$CHILD_ORG_ID" \
    -H 'anthropic-version: 2026-10-21' \
    -H "Authorization: Bearer $ANTHROPIC_API_KEY"
```